At a company that resells Claude access to real estate agencies, an engineer named Tunde has been pasting the agency's name at the top of every prompt as a way to mark whose request it is. He would like a proper way to say which customer a call was made for.

The Claude API handles this with user profiles, a beta feature. A user profile is a record of an entity that a platform serves, such as an end-user or a company buying resold access, and each profile has an `id` of the form `uprof_...`. Sending that `id` in the `anthropic-user-profile-id` header attributes the request to the profile's entity:

```
anthropic-user-profile-id: uprof_011CZkZCu8hGbp5mYRQgUmz9
```

Messages requests, Message Batches requests and token counting requests can all send the header, so Tunde can add the agency's profile ID to each of these request types.